A freelance machine learning engineer hosts her models on Cerebrium and uses Claude for much of her coding. She wants to know whether Cerebrium itself has published anything for Claude, so that she is not relying on a stranger's notes about the platform.

The answer is Cerebrium Skills, a plugin listed in the Claude marketplace at claude.com/marketplace/plugins/cerebrium-skills. Its listing describes the contents as "Official Cerebrium agent skills and hosted docs MCP." The word "official" settles her question about origin, and the phrase names the two kinds of thing she would get: agent skills for Cerebrium work, and an MCP for the documentation that is hosted.

To get the plugin, she opens that marketplace page and selects the "Add to Claude" link, which opens in a new tab.